**OG Ads Manager: supported ad platforms**

OG Ads Manager is a plugin listed in the Claude marketplace. According to its listing, it lets users report on and manage advertising on nine platforms from Claude: Google Ads, Meta Ads, Microsoft Advertising, TikTok Ads, LinkedIn Ads, Apple Ads, Snapchat Ads, Reddit Ads and ChatGPT Ads. The plugin handles both reading performance data and making changes, and a change to an ad account is shown as a preview that the user must confirm before it applies.